**Web -> CLI teleport and `awsAuthRefresh` output (Claude Code 2.0.24)**

Web -> CLI teleport is a Claude Code Web feature, going from the web version to the command-line interface, and support for it was added in Claude Code 2.0.24. That version also included a change specific to Bedrock: Claude Code began displaying `awsAuthRefresh` output when auth is required.